An e-sports tournament organizer issues its own server certificates and recently created a fresh certificate authority (CA). The Claude Enterprise MCP tunnel in front of its bracket server may or may not have been moved over, and a developer must find out which listed CA the install relies on.

With your own server certificate, on any deployment at release 3.0.0 or later, the file that counts is the `ca.crt` of the CA that signed the install's deployed `tls.crt`. That might not be your newest CA. From the directory holding that `ca.crt`, print its SHA-256 fingerprint:

```bash
openssl x509 -in ca.crt -noout -fingerprint -sha256 | cut -d= -f2 | tr -d : | tr A-F a-f
```

Find the 64 hexadecimal characters under **Certificates** on the tunnel's page before asking an Owner or Primary Owner to revoke a CA. Revoking one still in use fails requests immediately, until an Owner adds it again or you replace it.